**Troubleshooting: mismatched client classes and constructors in the Anthropic PHP SDK**

Setup code copied from one cloud platform to another can end up pairing a class with the wrong platform or the wrong constructor. Check your code against the cases below.

**The application needs Bedrock's `InvokeModel` API but imports `MantleClient`.** Amazon Bedrock has two PHP clients. `InvokeModel` belongs to `bedrock-runtime`, whose class is `Anthropic\Bedrock\Client`. Switch to that class and create it with `::fromEnvironment()` or `::withCredentials()`.

**The application targets `bedrock-mantle` but was set up with a static constructor copied from `Anthropic\Bedrock\Client`.** For Amazon Bedrock (`bedrock-mantle`), the class is `Anthropic\Bedrock\MantleClient`. Build it with `new` and pass the region by name:

```php
$client = new Anthropic\Bedrock\MantleClient(awsRegion: $region);
```

**Microsoft Foundry setup was modeled on the Vertex client's `::fromEnvironment()` call.** The Foundry class is `Anthropic\Foundry\Client`, and the constructor to use is the static `::withCredentials()`.

**A Google-managed deployment imports `Anthropic\GoogleCloud\Client`.** The name looks right, but that beta class is for Claude Models on Google Cloud (Anthropic managed). Claude Models on Google Cloud (Google managed) goes through `Anthropic\Vertex\Client`, which you create by calling its static `::fromEnvironment()` constructor.

In a file that refers only to `Client`, read the `use` statement first. `Anthropic\Bedrock\Client`, `Anthropic\Foundry\Client` and `Anthropic\Vertex\Client` all have the same short name, so the import shows which platform the code targets.